# On-call note: uninstall the Helm release, or leave it?

You were directed to rerun setup for a Claude Enterprise MCP tunnel on Helm. Exactly one situation calls for `helm uninstall`.

**Confirm that the repair applies.** If the tunnel's page in claude.ai has a **Beta** badge or **Beta token**, or no **Connect tokens** section, it is a research preview tunnel and needs release 3.0.0 or later. Below that release, use the upgrade from research preview or reach your Anthropic account team.

**Confirm the token.** Setup sometimes needs a token, for example to add its certificate authority (CA) to the tunnel. If it needs one and has none that is valid, switch to the procedure for running setup with a new token.

**Read the history.**

```bash
helm history mcp-tunnel -n mcp-tunnel
```

| What happened | Release | Action |
|---|---|---|
| Only a failed revision 1, so the first install failed | Uninstall | `helm uninstall mcp-tunnel -n mcp-tunnel`, then install the chart again |
| An upgrade failed | Keep installed | Run the same `helm upgrade` again |
| Anything else | Keep installed | Apply the change |

In the last row, a tunnel that uses your own CA needs `--set setup.force=true` placed after `-f values.yaml` for setup to run.

**Leave the Secret alone.** The `mcp-tunnel` Secret can hold a CA that is already on the tunnel, and setup keeps that CA. The uninstall in the first row preserves the Secret, so don't follow it with a manual delete. The same warning covers the Secret on Argo CD and `data/` on Docker Compose.